**Does `async_tools_unsupported` always mean I picked the wrong model?**

*Got a 400 creating a Claude Managed Agents session with async tools. `error.details.error_code` says `async_tools_unsupported`. I'm guessing it's purely a model problem?*

A model is only one of three possible causes. The code appears when a model doesn't support async tools, when async tools aren't offered to you as the caller, or when they aren't offered for that session's configuration. Swapping models therefore won't help in every case.

The remedy is to create the session again without the `async_tools` field and to tell the user that async tools are off. In Python:

```python
session = client.beta.sessions.create(
    agent=AGENT_ID,
    environment_id=ENVIRONMENT_ID,
)
```

That session's agent does nothing else until its tool calls have results.